To manage which contacts belong to an audience, Claude can call `audiences_add_contacts`, `audiences_list_contacts`, `audiences_remove_contact` or `audiences_remove_contacts`. To create, fetch, list, change or delete audiences, it has `audiences_create`, `audiences_get`, `audiences_list`, `audiences_update` and `audiences_delete`. These nine tools are among those listed for Bird, the Claude marketplace plugin for email, SMS, WhatsApp, calls and user verification.